`CLAUDE_CODE_USE_ANTHROPIC_AWS=1` routes Claude Code through Claude Platform on AWS instead of the default Anthropic API. Set it together with the workspace ID and the AWS region:

```bash
export CLAUDE_CODE_USE_ANTHROPIC_AWS=1
export ANTHROPIC_AWS_WORKSPACE_ID=wrkspc_01ABCDEFGHIJKLMN
export AWS_REGION=us-east-1
```

`ANTHROPIC_AWS_WORKSPACE_ID` is required, and Claude Code sends its value on every request as the `anthropic-workspace-id` header. Replace the example `wrkspc_01ABCDEFGHIJKLMN` with the workspace ID from your own Claude Platform on AWS setup.